**My Go program already reads a quarterly report into a `[]byte`. Can I hand those bytes straight to Claude, or do they need converting first?**

Convert them first. For a local PDF, the Anthropic Go SDK takes a base64 string, which is a text encoding of the binary file. Encode the bytes with the standard library, put the string in the `Data` field of `anthropic.Base64PDFSourceParam`, and wrap that in `anthropic.NewDocumentBlock`. The document block and your instruction go in the same user message:

```go
b64 := base64.StdEncoding.EncodeToString(pdfBytes)

msg := anthropic.NewUserMessage(
    anthropic.NewDocumentBlock(anthropic.Base64PDFSourceParam{Data: b64}),
    anthropic.NewTextBlock("Summarize this document"),
)
```

Add `msg` to the `Messages` slice of `anthropic.MessageNewParams` and send it to the Claude API with `client.Messages.New`. The source's `MediaType` and `Type` fields are set for you.